A developer builds a tool that drafts database schema changes. One agent handles the work well from start to finish, but she wants a second opinion on the plan and a review at the end. Her workaround copies the draft into a separate request to another model and pastes the reply back.

Giving the session an advisor in Claude Managed Agents (beta) replaces that step. The session's primary thread, its main thread, consults an advisor model mid-turn for guidance and keeps doing the work itself. The approach fits when one agent should do the job, with an advisor's judgment at key moments such as planning or a final review.

Only the primary thread can consult the advisor, so subagents cannot. Consultations are billed at the advisor model's rates. The advisor is set up in the agent's `multiagent` block, and advisor models are not available on Amazon Bedrock.